`inline`, `builtin`, `skills-dir`, and `synced` are names Claude Code uses for plugins that don't come from a marketplace, so a plugin marketplace can't use them. `inline` marks plugins loaded with `--plugin-dir`, `builtin` marks built-in plugins, `skills-dir` marks plugins auto-loaded from `.claude/skills/`, and `synced` marks plugins synced from your claude.ai account. The name `claude-plugin-test` is reserved too.